**Tracing the earnings query through the S&P Global Sales/BD tear sheet**

In the partner-built S&P Global plugin (anthropics/financial-services), the tear-sheet skill's Sales / Business Development briefing starts from three queries, with follow-ups if results are incomplete. This sequence tracks the second one.

**1. Before it runs.** Query 1 collects the company profile and financials for the last 2 fiscal years, for the Header, Company Overview and Financial Snapshot.

**2. The query itself.** Query 2 asks about strategy and the most recent earnings call. Query 3 follows, covering relationships and news for Key Relationships and Recent News.

**3. First use: the header.** Forward guidance and EPS (earnings per share) data come from Query 2. The reference file therefore tells Claude to fill the header from `earnings.txt`, which holds the earnings results, and not just from `company-profile.txt`, which holds the profile.

**4. Main use: Strategic Priorities & Management Commentary.** The premise is that a rep who knows what the CEO is talking about can align the pitch. The reference states, "This is NOT an earnings recap," and forbids reusing the bullets of the equity research tear sheet. The task is to extract 3-5 strategic themes, each with a thematic label and supporting data points. One of the reference's illustrative bullets reads:

> **Margin Expansion:** CEO cited operational efficiency as a top priority, targeting 200bps of operating margin improvement through automation.

Every bullet should answer the question, "What does this company care about right now, and what evidence supports it?"

**5. If no earnings call data is available.** Private companies commonly have none. In that case a part titled "Recent Developments" takes the place of the strategic priorities, using whatever news or announcements the tools return.